**I'm new to these reports and I see one project listed several times, with an identical ID and identical tag value. Are these duplicates I should drop?**

No, keep them, because each row covers something different. The Usage and Cost Analytics API (beta, header `analytics-usage-cost-2026-08-24`) repeats a project's ID and tag value for two reasons. If the request sets `time_bucket_width`, every time period gets a separate row. If the request also groups by another dimension, every combination gets a separate row.

Look at your request for either setting. The parameter's spelling varies by SDK language: Java and PHP use `timeBucketWidth`, while C# and Go use `TimeBucketWidth`.